`/code-review`, the pull request (PR) review command in Anthropic's Code Review Plugin, can run without any comment appearing on the PR. The plugin's README lists five conditions to check. Four of them cause the review to be skipped: the PR is closed, the PR is a draft, the PR is trivial or automated, or the PR already has a review. The fifth is that no issue reached a confidence score of 80 or higher on the 0-100 scale, in which case no comment is needed.